**Q: We have seats on the Claude Team plan for scientists, but our next project needs far more capacity than a seat gives us. Does Anthropic offer anything bigger for research?**

Look at AI for Science, Anthropic's grant program for ambitious research projects that need more capacity than a seat on the Claude Team plan for scientists provides. The program is application-based and reviewed on merit, so your project has to apply and be assessed. Details about the program and how to apply are in the announcement "Introducing Anthropic's AI for Science Program" at anthropic.com/news/ai-for-science-program.